After moving a fleet-dispatch summarizer into the company's AWS account, an engineer copies `claude-opus-4-5-20251101` from the old Claude API configuration and asks which value Amazon Bedrock expects instead.

Bedrock uses its own style of model ID. Claude Opus 4.5 is offered there on the `bedrock-runtime` endpoint, which carries the InvokeModel and Converse APIs, and the ID to pass is:

```
global.anthropic.claude-opus-4-5-20251101-v1:0
```

That string, including the `global.anthropic.` prefix and the `-v1:0` suffix, replaces the Claude API ID for either of those two APIs. It should not be confused with Claude Platform on AWS, a separate offering whose ID for the model is `claude-opus-4-5`. Since Claude Opus 4.5 is deprecated and retires on January 22, 2027, the engineer should also plan a move to Claude Opus 5.6, its recommended replacement.